Daniel maintains an open-source library and has one firm rule for Claude Code: the generated files in his project must never be edited by hand. The rule currently sits in the file used by auto memory, and he wonders whether that is the right home for it.

As of Claude Code 2.1.348 it is not. That release changed auto memory so that `MEMORY.md` is no longer presented to Claude as instructions it must follow exactly. The changelog names the alternative directly: "put strict rules in `CLAUDE.md`".

Daniel's fix is to open `MEMORY.md`, find anything meant as a hard requirement, and write it into `CLAUDE.md`. His rule about generated files is strict, so `CLAUDE.md` is where it goes.